A vice president at an infrastructure fund builds a model in a spreadsheet, turns its numbers into slides, writes the memo in a word processor and circulates everything by email. His question is whether an AI assistant is limited to one of these programs or can help with work that passes through several.

"Claude for Investing Teams", Anthropic's on-demand webinar for private-markets firms, covers this point. One of its listed topics is how Claude works both inside and across Excel, PowerPoint, Word and Outlook. The use cases it gives as examples are deal screening, going from diligence to IC (investment committee), portfolio monitoring, and reporting and LP (limited partner) communications.

For someone preparing a committee package, the diligence-to-IC material is the closest match. The live walkthroughs in the webinar use Claude Cowork and the Office Agents for those four Microsoft applications.